A freelancer's dashboard numbers each new checklist item with a home-made counter, because the request that adds an item carries no identifier. She would rather use the real one.

With todo tracking in the Python Agent SDK, the assigned task ID isn't in the `TaskCreate` input; it arrives with the tool result. A tracker therefore parks each call's `subject` and `activeForm` (the label shown while a task is active) in a `pending_creates` dict keyed by the `ToolUseBlock`'s `block.id`:

```python
self.pending_creates[block.id] = {
    "subject": block.input.get("subject", ""),
    "activeForm": block.input.get("activeForm") or block.input.get("active_form"),
}
```

When the matching `ToolResultBlock` arrives, its `tool_use_id` retrieves the entry:

```python
create = self.pending_creates.pop(block.tool_use_id, None)
```

She then stores the task under the ID from the message's `tool_use_result`. `TaskCreate` is available by default only on Claude Opus 4.7, Claude Sonnet 4.6, Claude Haiku 4.5 and earlier models; other models need an opt-in such as `CLAUDE_CODE_ENABLE_TODO_TOOLS=1`.